**I'm building a model picker with Next and Back buttons on top of the Claude API. Next works, but I assumed paging only goes forward. Do I have to cache earlier pages for Back?**

Caching isn't required, because List Models (`GET /v1/models`) pages backward too. Each response carries `first_id`, the first ID in its `data` list. Pass that value as the `before_id` query parameter, and you receive the page of results immediately before that object.

```bash
curl "https://api.anthropic.com/v1/models?before_id=$FIRST_ID" \
    -H 'anthropic-version: 2026-10-21' \
    -H "Authorization: Bearer $ANTHROPIC_API_KEY"
```

In this command, `$FIRST_ID` holds the `first_id` of the page currently on screen. Since `first_id` can be null, confirm that it is set before wiring it to the Back button.